Mr. Okafor teaches chemistry and uses Claude for Teachers. His account is covered by a Claude Enterprise domain claim, and he assumes an email with his data will arrive after the account closes, as it does for other users.

It won't. Claude for Teachers and FERPA-covered accounts don't get a download link, whether the user picks "Start fresh" or lets the deadline pass. The data has to be exported and downloaded ahead of time: before choosing "Start fresh," or before the deadline if no choice is made.

The place to export depends on the account type:

- Claude for Teachers: Organization settings > Data and privacy
- FERPA-covered accounts: Settings > Privacy

If the export isn't possible for him, he should contact Support on the same schedule, before choosing "Start fresh" or before the deadline.